Anthropic's dcf-model skill, part of the model-builder plugin in the anthropics/financial-services repository, sorts the terminal growth rate (the perpetual growth rate used to compute terminal value) into three bands. Conservative is 2.0-2.5%, which the skill labels the GDP growth rate. Moderate is 2.5-3.5%. Aggressive is 3.5-5.0% and is reserved for market leaders only. The skill also sets a ceiling: the rate should not exceed the risk-free rate or long-term GDP growth.